Tomasz, a paralegal, wants to try trademark research in Claude this afternoon without signing up for anything. Later he would like Claude to read the deadlines he tracks for his clients. He asks a colleague which of these requires a login.

For the GleanMark plugin, the line falls between public research and the user's own material. Public research needs no account, so Tomasz can ask Claude today who owns a mark or why an application was refused.

Signing in with a GleanMark account adds more. Claude can then also run knockout searches and read the user's own portfolios, clients and deadlines. One condition applies: these features work within the user's plan. To have Claude read his client deadlines through GleanMark, Tomasz has to be signed in to his GleanMark account, and what Claude can do there is bounded by the plan he holds.